One rule covers every declined client in the runbook of a catering-quote platform: reroute their requests. An engineer notices that two caterers are set up differently from the rest and asks whether the rule fits them.

It fits most clients, but not those two. The platform offers Enterprise Frontier Safeguards (EFS) and reads each customer's user profile on a schedule. For a caterer on EFS, the value `rejected` in `programs.efs.status` (`Programs.Efs.Status` in C# and Go) calls for moving that customer's traffic off EFS. The two exceptions get zero data retention (ZDR) instead of EFS. For them, the rules for stopping ZDR replace that response, and they also replace the usual response to a feature that reads `inactive`. The runbook needs a branch on whether the customer gets EFS or ZDR before it acts on `rejected`.